**Update Slack Workspace (Claude Tag, Anthropic beta API)**

Update Slack Workspace changes the settings that a Slack workspace stores for Claude Tag.

```
POST /v1/organizations/claude_tag/slack_workspaces/{id}
```

It is a partial update with three rules. A setting left out of the request is unchanged. A setting sent as null is cleared, so the workspace inherits it. If any value is refused, no setting in the request is stored.